The callback handler for an aquarium logging app's connector is still an empty function. The browser has just returned from Claude's approval page, and the developer must turn that into a known user.

For signing up with Claude, a Beta Service whose endpoints and behavior can change, the authorization server works through four steps. First, it uses the returned `state` to find Claude's saved request and checks the callback's `iss`. Second, it exchanges the code and validates the ID token. Third, it searches for an existing account by `sub`, the identifier the OAuth app gives the person, and then by email address. An email match can require the person to log in to that account first. Finally, when no account turns up, the server presents its privacy policy and its own terms before it creates one.